**Q: Reviewing a teammate's migration to Claude's computer use toolset. What should I check on the `tool_result` side?**

Look for two things in every result that answers a member call, meaning a call to one of the `computer_toolset_20260801` tools such as `screenshot`, `left_click` or `type`.

First, the result must carry `"toolset_name": "computer"`, echoing the same field on the `tool_use` block it answers. Adding it is one of the migration steps from `computer_20251124` or `computer_20250124`, so confirm that every code path that builds a result includes it.

Second, the result's content may hold only `text` and `image` blocks. Flag any path that puts another content type there. When an `image` is a screenshot or zoom capture, it also has to fit the model's image limits already.